**When looping over Claude's `/v1/models` results, how do I know I've reached the end?**

Watch the boolean `has_more` in each List Models response from the Claude API. It indicates whether more results exist in the page direction you requested, so `true` means that another page is waiting and `false` means that you can stop.

The direction matters. If you are moving forward with the `after_id` query parameter, `has_more` describes results after the current page. If you are moving backward with `before_id`, it describes results before it. A forward loop therefore requests a page, reads `has_more`, and, while it is `true`, sends the response's `last_id` as the next `after_id`.